While publishing the list of permissions for her ticketing Model Context Protocol (MCP) server, Amara thinks about being helpful: if she advertises the permission associated with long-lived access, connecting apps might keep users signed in longer.

That permission is the `offline_access` scope, and an MCP server is the wrong place to announce it. Under the MCP authorization specification, version 2026-07-28, which covers HTTP-based transports, MCP servers are protected resources. They SHOULD NOT include `offline_access` in the scope of a `WWW-Authenticate` header, nor in the `scopes_supported` field of their Protected Resource Metadata (RFC 9728). The reason is that refresh tokens are not something the resource requires.

Amara leaves it out of both places. A client that wants refresh tokens looks elsewhere: it MAY request `offline_access` when the authorization server's metadata lists that scope in its own `scopes_supported`.